A bundle attached directly to a channel gives Claude Tag its connectors and repositories in that channel, and it applies in a Slack Connect channel (one your Slack workspace shares with another company) where Claude answers. It doesn't matter whether the bundle was attached before or after the channel was shared, or who attached it. The exception is a bundle set to apply only in channels with guests. Once a bundle applies, Claude can use its connectors and repositories for anyone it answers there, including the other company's people.